**Decision Guide: When CodeRabbit Matches a Team's Needs**

This guide sets out the situations that CodeRabbit, a code review platform powered by Claude, is described as addressing in its Claude Marketplace listing.

**If the team must trust large amounts of AI-generated code.** The listing describes CodeRabbit as a collaborative AI platform for software engineering teams that have to understand, validate and trust code produced by AI at scale, and that want to turn such code into production-ready software.

**If the same standard should apply to every author.** CodeRabbit lets a team define custom pre-merge checks, meaning checks applied before a change is merged, along with code guidelines. These enforce the team's quality bar automatically, whether a human or an AI agent wrote the code.

**If engineers want code knowledge where they already talk.** Codebase understanding from CodeRabbit is available inside Slack. It spans planning, review, ticket triaging and incident response, so engineers do not have to switch tools for those activities.

**If the organization already has a commitment with Anthropic.** CodeRabbit can be bought through the Claude Marketplace, and an organization with an existing Anthropic commitment can apply that commitment to the purchase. The listing offers a "Request to buy" option and invites organizations to contact the team to find the right path for them.